# Troubleshooting Claude apps gateway behind an AWS load balancer

These entries apply to Claude apps gateway, the private endpoint that Claude Code developers sign in to, when it runs behind an internal Application Load Balancer (ALB) with Amazon Bedrock upstream, as in Anthropic's AWS example. That example is a working illustration rather than a supported production deployment. The relevant parts of `gateway.yaml` are:

```yaml
listen:
  host: 0.0.0.0
  port: 8080
  public_url: https://claude-gateway.internal.example.com
  trusted_proxies: [<your-alb-subnet-cidrs>]

upstreams:
  - provider: bedrock
    region: <your-region>
    auth: {}
```

**The sign-in redirect points at the wrong host.** Check `listen.public_url`. The gateway derives the identity provider's `redirect_uri` and its own discovery document from that field only, so adjusting `X-Forwarded-*` headers changes neither. The value is the external `https://` origin and is mandatory for a non-loopback bind such as `0.0.0.0`.

**Audit events show the load balancer's IP.** Check `listen.trusted_proxies`. Unless the TCP peer is within a listed range, `X-Forwarded-For` isn't honored, and per-IP sign-in rate limits record the load balancer's address too. List the CIDRs of the subnets that the ALB is attached to, and the gateway walks past trusted hops to the developer's IP. Every host in those subnets becomes a trusted proxy, so keep the corporate CIDR from overlapping them and keep untrusted workloads out.

**It is unclear which credentials reach Bedrock.** With `auth: {}`, the gateway uses the AWS default credential chain. Inspect the task role on ECS, or the IRSA (IAM Roles for Service Accounts) role on EKS.

**IAM is correct but the account lacks model access.** In commercial regions Bedrock enables model access by default, so look at Anthropic's use case form, which an account submits once. Pick an Anthropic model from the Model catalog in the Bedrock console and complete the form. Access is granted as soon as it is submitted.